Archiving a federation rule in the Claude API calls for an OAuth access token with the `org:admin` scope, which can come from `ant auth login --scope org:admin` or from a workload identity federation rule. An Admin API key will not do. With that token, the caller sends a POST request to `/v1/organizations/federation_rules/{federation_rule_id}/archive`, substituting the ID of the rule. This is the Archive Federation Rule endpoint.